A nightly script at a university reports the effective Claude configuration of every connected Slack room. One night it gets a 503, and another night a saved cursor will not continue the listing.

Both relate to `include_inherited=true` in the Claude Tag endpoints of Anthropic's beta Organization API. On List Slack Channels, Get Slack Channel, List Slack Workspaces and Get Slack Workspace, that option makes `settings` hold what applies in each channel or workspace. If a settings level could not be read, the request fails with 503 instead of resolving values against that level.

The cursor rule concerns the two list endpoints, `GET /v1/organizations/claude_tag/slack_channels` and `GET /v1/organizations/claude_tag/slack_workspaces`. A `page` cursor resumes only a request that uses the same `include_inherited` value, so the script has to keep it constant across pages.